**Style guide entry: spelling MCP fields in our Go, C#, Java and PHP services**

Our services create agents with Claude Managed Agents (beta) and attach Model Context Protocol (MCP) servers to them. Design documents use the JSON field names. Code uses the spelling of its SDK, listed here.

| JSON name | Java, PHP | C# | Go |
| --- | --- | --- | --- |
| `mcp_servers` | `mcpServers` | `McpServers` | `MCPServers` |
| `mcp_server_name` | `mcpServerName` | `McpServerName` | `MCPServerName` |
| `url` | `url` | `Url` | `URL` |
| `default_config` | `defaultConfig` | `DefaultConfig` | `DefaultConfig` |
| `permission_policy` | `permissionPolicy` | `PermissionPolicy` | `PermissionPolicy` |

C# and Go also capitalize the single-word fields: `Tools`, `Configs`, `Enabled`, `Name` and `Type`. The two languages part ways on acronyms, since Go writes `MCP` and `URL` in full capitals and C# writes `Mcp` and `Url`.

**Rule 1: add servers and toolsets in pairs.** A server entry (`type`, `name`, `url`) needs an `mcp_toolset` in the tools array that repeats the server's name. In Go, the toolset's `MCPServerName` must equal the `Name` of an entry in `MCPServers`. The API rejects an agent definition that has a server without a toolset, or a toolset without a declared server.

**Rule 2: enable tools by name when the agent needs only a few.** The JSON form is:

```json
{
  "type": "mcp_toolset",
  "mcp_server_name": "github",
  "default_config": { "enabled": false },
  "configs": [
    { "name": "get_issue", "enabled": true },
    { "name": "list_issues", "enabled": true },
    { "name": "add_issue_comment", "enabled": true }
  ]
}
```

In C# and Go this means setting `DefaultConfig.Enabled` to `false` and filling `Configs`; Java and PHP set `defaultConfig.enabled`. The pattern also holds back tools that the server operator introduces later, which remain off until we review them.